Which account and which permissions apply when Claude works on Zendesk tickets? With the marketplace plugin that brings live Zendesk Support workflows into Claude, the answer is the user's own existing Zendesk account and the permissions attached to it. That plugin is Zendesk MCP Bridge, and it also requires enrollment in the Zendesk Bridge Open EAP before it can be used.